**My cleanup script can't get rid of some sessions. Why?**

I'm new to Claude Managed Agents (beta). The script tries to delete every old session, and the active ones won't go away. I'm also unsure whether deleting is what I want, since we sometimes reread transcripts.

**Answer:** A running session can be neither archived nor deleted. Have the script wait until the session is `idle`, sending `user.interrupt` first if you mean to stop it.

Since you reread transcripts, archive the sessions. Archiving keeps the history and blocks new events. Deleting is permanent: it removes the session record, its events, and its sandbox. Reserve deletion for sessions whose history you no longer need.